**`compaction_block_misplaced` in the Claude Messages API**

`compaction_block_misplaced` is an error code that the Claude Messages API returns with HTTP status 400. Either of two conditions triggers it: the `compaction` block is not the first block of the conversation, or the block is in a `system` message. Its `details` is a `CompactionBlockMisplacedErrorDetails` object holding:

```
error_code: "compaction_block_misplaced"
```